**Briefing: the Basic Music plugin**

Basic Music is a plugin listed in the Claude plugin marketplace on claude.com, at https://claude.com/marketplace/plugins/basic-music. Its maker is named as system operator, and the listing is marked "Anthropic verified."

The listing describes the plugin in one line: "Chord shapes, easier chords with a capo, tunings, strums, a metronome and songs to play." That line names six offerings, and each rests on an ordinary musical term.

- **Chord shapes** are the finger positions that produce a chord, meaning several notes sounded together.
- **Easier chords with a capo** refers to the capo, a clamp placed across the strings of a fretted instrument to raise their pitch.
- **Tunings** are the sets of pitches to which an instrument's strings are set.
- **Strums** are the ways a player sweeps across the strings in rhythm.
- **A metronome** is a tool that marks a steady beat.
- **Songs to play** complete the list.

Two names appear on the Basic Music listing, and they have different roles. The plugin was made by system operator, while Anthropic's name appears in the verification label. A correct citation therefore calls Basic Music an Anthropic verified plugin made by system operator.